Players of a fantasy role-playing game chat with an innkeeper character powered by the Claude API. One chat involves many calls, and the C# developer wants her traces to show which calls belong to the same chat. Her current method is comparing timestamps by hand.

The Anthropic C# SDK lets her set an OpenTelemetry conversation ID, a label for the calls of one conversation. Starting from an existing `AnthropicClient` named `client`, she derives a client with `WithOptions`, sets `OpenTelemetryRequest` with a `ConversationId`, and makes that chat's calls through the result:

```csharp
var conversation = client.WithOptions(options => options with
{
    OpenTelemetryRequest = new() { ConversationId = "conv_42" },
});
var message = await conversation.Messages.Create(parameters);
```

The call is made on `conversation`, since that object holds the ID `conv_42`. For another player's chat, she derives another client with a different ID.